**How background sessions kept their permission settings in Claude Code 2.1.143**

Before May 15, 2026, a background session launched from `claude agents` was put into auto mode in place of the configured default. Claude Code 2.1.143 ended that override by honoring `permissions.defaultMode` in settings.json. A worker forked with `/bg` or `←`-detach also retained bypass-permissions as an option in its Shift+Tab cycle, because `--allow-dangerously-skip-permissions` was carried over. Skipped permissions lasted through a retire and wake as well, for sessions started with `claude --bg --dangerously-skip-permissions`.